**My understanding is that `/bug` in Claude Code attaches the whole last API request, including what I put in `CLAUDE_CODE_EXTRA_BODY`. Still true?**

No. Claude Code 2.1.273 (September 15, 2026) narrowed what the `/bug` and `/feedback` commands took from the last API request. After that release, a report included only the model-behavior params from the request, which are the model, the system prompt and the tools.

Two things were left out: request metadata, and fields supplied through `CLAUDE_CODE_EXTRA_BODY`. Note that the system prompt and tools from the last request were still included, so the report wasn't stripped of request content entirely. The rule covered both commands equally, so filing through `/feedback` took the same params from the request as filing through `/bug`.